**Q: I administer Claude Code for our team, and one developer's sessions don't seem to pick up our server-managed settings. How do I find out why?**

Ask the developer to run `/doctor` or `/status` in Claude Code. Version 2.1.248 (August 27, 2026) added diagnostics for server-managed settings in two forms. The first was a warning at startup when the settings fail to load. The second was a line in both `/doctor` and `/status` that explains either the load failure or the reason the settings weren't fetched at all.

The reasons given for not fetching were the use of a Bedrock, Vertex or third-party provider, or a custom `ANTHROPIC_BASE_URL`. Have the developer check `claude --version` first, since these diagnostics arrived in 2.1.248.